**Q: Team plan, three Standard seats plus two Premium. Which usage tier after linking? And do the credits help us climb further?**

Your Claude Console organization moves up to at least the Build tier. Linking to an eligible Claude Max, Ultra, or Team plan guarantees at least the Start tier, and monthly credits over $200 USD raise that floor to Build. Your seats pool to $260 USD a month (3 × $20 plus 2 × $100), which clears the threshold. Max ($100 USD) and Ultra (exactly $200 USD) aren't over it, so their floor is Start.

As for climbing, no. Apart from that floor, claiming the credits leaves your usage tier unchanged, and these credits don't count toward reaching a higher tier.